Handover notes at a dental-lab order portal list, for each stored login that Claude uses from Slack, the URL paths it applies to. The departing developer filled in most rows by script, but a few stayed empty however she queried them.

In Claude Tag, these logins are Bundle credentials, and the stubborn rows belong to read-only ones. A read-only credential's paths appear only in claude.ai. Reading the credential through the Claude Tag API won't supply them. Lining up Activity Feed events with the same `rule_id` won't either, since credential events and rule events never hold the text of a path prefix or path pattern.

She should open claude.ai and copy those paths by hand. For the other credentials, reading the credential gives the current text. The Claude Tag API is in beta and limited to Claude Enterprise organizations.